**The prefix check case test: three outcomes**

The prefix check case test changes the `system` prompt ahead of a thinking block, then resends the conversation to the same model (Claude Fable 5.1, Claude Opus 5.5, Claude Sonnet 5.5, or Claude Haiku 5.5) with the `thinking-binding-controls-2026-08-01` beta header and `prefix_mismatch_behavior` unset. The Claude API returns one of these:

- A 400 error saying `bound to a different conversation`: the request was rejected.
- A 200 with `thinking_mismatch_allowed` entries in `input_transformations`: failing blocks reached Claude.
- A 200 with an empty `input_transformations`: no block failed, so the test shows nothing. Check that the conversation holds a thinking block from that model.